An engineer at a ticket-resale marketplace is scripting the setup of organization webhooks for her Claude Console organization. She has signed in with the `ant` CLI as an admin and wants to know whether any admin token will do for those endpoints.

Workspace scoping decides it. On Claude Platform, the organization webhooks endpoints accept a token with the `org:admin` scope, a short-lived credential that acts as a person or a service account to manage an organization. That token has to be scoped to the default workspace or to no workspace at all. A token scoped to some other workspace doesn't meet the condition.

To get a token with no workspace scope, she signs in under a separate profile with `--scope "org:admin"` in place of the `--admin` flag:

```bash
ant auth login --profile webhooks --scope "org:admin"
```

Signing in with this scope requires the admin role.